`ant auth logout --profile`, followed by a profile name, revokes that profile's tokens on the server and deletes its credential. It is useful after `org:admin` work on a Claude Console organization, because an admin profile of the `ant` CLI keeps its credential on disk even after you switch to another profile. Run it if your next admin session won't need that credential:

```bash
ant auth logout --profile admin
```